# Why a fake mcpdo daemon gets no credentials

Suppose a process listens on the Unix socket or Windows named pipe where the mcpdo daemon, `mcpdod`, is expected and pretends to be it. In MCP Inspector v2 the impostor obtains no credentials, because an `mcpdo` command sends nothing until the other side has shown that it possesses the matching token. The command repeats this proof for each connection it makes to the daemon. The mechanism is known as the `hello` challenge.